A city's recreation department asked Claude Opus 4.6 for a swim-lesson registration app. Waitlists, sibling sign-ups and the calendar all function, yet a resident's first comment reads, "A bot obviously made this."

Users have a name for that look: "AI slop," the generic patterns that models can default to when nobody gives them design guidance. Lack of ability is not the cause, since Claude Opus 4.5 and Claude Opus 4.6 build complex, real-world web applications with strong frontend design. The request described only features.

Anthropic publishes a system prompt snippet that encourages more distinctive front ends. It opens like this:

```text
<frontend_aesthetics>
You tend to converge toward generic, "on distribution" outputs. In frontend design, this
creates what users call the "AI slop" aesthetic. Avoid this: make creative, distinctive
frontends that surprise and delight.
```

The developer adds the complete snippet, which continues with guidance on typography, color, motion and backgrounds, to the system prompt.